**Our finance team prefers paying after the fact. Can we use the Claude API without buying credits upfront, and who do we talk to?**

Yes, through monthly invoicing. Under that model a Claude Console organization is billed monthly in arrears, meaning after the usage has happened, instead of buying credits ahead of time. It applies to Console organizations that have an invoicing arrangement set up through Anthropic's Sales team, so Sales is who to contact. The same team handles requests for custom rate limits and hands-on support, which you can raise with them if your organization needs those as well.